**Checking my arithmetic on a Claude Opus 5.5 call**

*2,000-token prompt, 3,000 thinking, 500 answer. I got $0.012 for the thinking. Correct?*

That figure uses the input rate, and new thinking is billed as output. Claude Opus 5.5 charges $4 per million input tokens and $20 per million output tokens in USD, which gives:

| Part | Tokens | Billed as | Cost in USD |
| --- | --- | --- | --- |
| Prompt | 2,000 | Input | $0.008 |
| Thinking | 3,000 | Output | $0.06 |
| Answer | 500 | Output | $0.01 |

The thinking costs $0.06, the largest of the three items and more than the prompt and the answer combined.